A factory's process engineer has devised an etch step that gives the company a real edge. Management wants a patent because the step matters so much, but nobody could tell from outside if a rival copied it inside its own plant.

The invention-intake skill, part of the ip-legal plugin in Anthropic's claude-for-legal repository, tells Claude to flag detectability before strategic value. Detectability asks whether the company could tell that a competitor was infringing. An undetectable invention that would be "high strategic value" as a patent is usually higher strategic value as a trade secret, and publishing a patent on it gives it to competitors in exchange for an asset that can never be enforced. Claude must not recommend PURSUE, the verdict that leads to a prior-art search and attorney review, on an undetectable invention without addressing the trade-secret alternative.